# Decision Guide: Which Setting Governs Approvals in Claude Desktop?

Two October 2026 releases of Claude Desktop changed when Cowork and Code act without asking. Find your situation below.

**You want to turn off Skip all approvals in Cowork for an organization.** Use the organization's Cowork setting. Version v4.29.0 (2026-10-27) made this mode follow that setting instead of the organization's Claude Code settings. A device's own Claude Code managed settings still apply. When an admin turns Skip all approvals or Auto off, tasks in that mode drop lower at their next start or message. This change did not reach third-party (3P) deployments.

**You are writing a Cowork scheduled task that fetches a web page.** If the task runs outside Auto and Skip all approvals modes, name the URL in its instructions, or let it be found by search or an earlier fetch. Version v4.29.0 introduced this requirement, again not for third-party deployments.

**You run Code sessions in a third-party deployment in Auto or Bypass permissions mode.** Expect an approval request before a dev server starts from `launch.json`. Version v4.4212.0 (2026-10-29) added the request where shell commands are limited by Claude Code's sandbox (the default on macOS, Linux and WSL) or by deny or ask rules in managed settings.

**You need a device-level control although the claude.ai admin console has managed settings.** Version v4.4212.0 made three entries apply in that case: `remoteControlAtStartup: false`, `disableBrowserExternalNavigation` and `browserExternalPageTools`. Put them in the device's Claude Code managed settings, which are `managed-settings.json` or its MDM or HKLM policy.